Marta administers Zoom for a regional hospital network's conferencing team and needs her internal dashboard to show, and sometimes change, the TSP information held for the whole account, as opposed to one user's entry. She tried looking for a plain `tsp:read:tsp` and found nothing. According to the granular scopes reference in the partner-built Zoom plugin of anthropics/knowledge-work-plugins, the account-level TSP endpoints have only `:admin` and `:master` scopes. "Get account's TSP information" uses `tsp:read:tsp:admin` or `tsp:read:tsp:master`. "Update an account's TSP information" uses `tsp:update:tsp:admin` or `tsp:update:tsp:master`. The resource here is `tsp`, distinct from the `tsp_account` resource of the per-user endpoints, which do list unsuffixed scopes. Her dashboard needs one suffixed read scope and one suffixed update scope.